Shoppers at a garden-center chain scan a code on each plant pot and read care instructions that Claude wrote. The instructions cost nothing, and there is no box to type into. The developer reasons that since only staff ever touch the API, the setup counts as in-house.

That reasoning fails for Enterprise Frontier Safeguards (EFS), which is in beta on Claude Platform. The Verification Portal (portal.anthropic.com) classes an organization by who uses the product. **Internal use** means only the company's own team uses Claude, such as for coding help. **Customer use** means people outside the business use the product or service, even when it is free and even when end users cannot prompt the model.

The shoppers are outside the business, so the care-instruction organization is **Customer use**. An organization where only the chain's engineers get coding help would be **Internal use**.